When a plugin being tailored to an organization holds files matching `commands/*.md`, Claude handles them just as it handles `skills/*/SKILL.md` files. The reason given is that the Cowork UI shows the contents of a legacy `commands/` directory together with skills, under one "Skills" concept. This rule and its explanation come from the cowork-plugin-customizer skill in Anthropic's knowledge-work-plugins repository on GitHub.